`platform_agent_session_resource_added` is the activity type that the Claude API's compliance activity feed, `GET /v1/compliance/activities`, uses when a resource was attached to an agent session. Its object, `PlatformAgentSessionResourceAdded`, carries two identifiers: `resource_id` for the resource that was attached, and `session_id` for the session it was attached to. An excerpt, with the other fields omitted:

```json
{
  "type": "platform_agent_session_resource_added",
  "resource_id": "resource_01HX...",
  "session_id": "session_01HX..."
}
```